**Q: We have a huge repo with lots of components. How do I steer Claude Design toward the right ones?**

Two habits help, whether you use a design system or work from Claude Code in the repository.

First, name the components in your prompts. A phrase such as "use the ProductCard component" tells Claude exactly which one you mean. You can also point at an existing screen, as in "follow the same layout as the settings page".

Second, point Claude at the interface code. In a large repository like yours, tell Claude which package or folder holds the components. A single prompt can do both by naming the folder and then the components you want in the Claude Design prototype.